**I'm writing a Claude Code mod and my content is too wide and too long. What props are there for overflow?**

Claude Code 2.1.326, released November 16, 2026, added three options across two components. A mod's `Box` gained `overflowX="scroll"`, and a mod's `Text` gained `maxLines` and `wrap="clip"`. Keep the pairing straight, because each was added to a specific component: the horizontal overflow option belongs on the `Box`, while the line limit and the clip value for `wrap` belong on the `Text`. Since they arrived in 2.1.326, check `claude --version` before relying on them in your mod.